**Q: My template is written and the helpers from the Claude Cookbook's synthetic test data recipe are defined. What do I call to get the very first test case?**

A: Call `get_test_data`, the helper in the Python recipe "Generate synthetic test data for your prompt template" that builds the generation prompt and sends it to `claude-sonnet-5-5` through the Claude API. Its signature is `get_test_data(prompt_template, examples, custom_planning=None)`. For the first run, pass an empty example list and no plan:

```python
planning_text = None
USER_EXAMPLES = []
result = get_test_data(prompt_template, USER_EXAMPLES, planning_text)
```

With `planning_text` set to `None`, Claude is asked to write its own plan in `<planning>` tags. With `USER_EXAMPLES` empty, it invents a value for each `{{variable}}` placeholder without examples to draw on. The returned `result` is the text of Claude's reply.